**`auth.mcp_oauth.refresh.refresh_token_wo`**

`refresh_token_wo` is the OAuth refresh token that the API uses to get a new access token when the current one expires. In the Anthropic Terraform provider's `anthropic_beta_vault_credential` resource it is a sensitive, write-only string inside `auth.mcp_oauth.refresh`, and setting it needs Terraform 1.11 or later. Terraform never stores it. A new value reaches the API in place only when the number in `refresh_token_wo_version` changes too.

```terraform
# Inside auth.mcp_oauth.refresh
refresh_token_wo         = "example_refresh_token"
refresh_token_wo_version = 1
```